**For my monthly report, should I add the advisor's cost on top of the session total?**

Don't, or you'll count it twice. In Claude Managed Agents (beta header `managed-agents-2026-04-01`), the tokens used by an advisor, the stronger roster model that the working agent consults mid-turn, are extra spend: they are billed in addition to whatever the primary thread used. But the session-level `usage` aggregate has already counted them, and it carries a `list_cost` of its own.

So the session's `list_cost` is the complete figure, with advisor consultations included. Use the `usage` on the individual advisor threads only when you want to know what share of that total went to advice.